"My checklist panel opens, but I have to click into it before any key works," a release manager tells the teammate who built it as a Claude Code mod, a plugin that draws its own interface.

The panel is a pane, and a pane receives keys once it has keyboard focus. It gets focus in three ways:

- The mod opens it with `focus: true` from a command or a press.
- The user presses Ctrl+X then Tab.
- The user clicks it, which in the terminal needs fullscreen rendering.

The teammate should open the pane with `focus: true` from the checklist command. Claude Code grants that request only while the prompt is empty and nothing else has keyboard focus. If the pane opens while the release manager is halfway through a sentence, it doesn't take her keystrokes, and she can move to it with Ctrl+X then Tab.